**Q: Could you show me the Python for a Claude Managed Agents coordinator that has both specialists and an advisor?**

List everything in `multiagent.agents`. This uses the `managed-agents-2026-04-01` beta, and the typed roster shape needs `anthropic>=0.121.0`.

```python
import anthropic

client = anthropic.Anthropic()
WORKER_MODEL = "claude-sonnet-5-5"
ADVISOR_MODEL = "claude-opus-5-5"

client.beta.agents.create(
    name="research_coordinator",
    model={"id": WORKER_MODEL},
    system="Delegate research to your specialists, then synthesize their reports.",
    tools=[{"type": "agent_toolset_20260401"}],
    multiagent={
        "type": "coordinator",
        "agents": [
            "agent_01Res...",
            {"type": "agent", "id": "agent_01Aud...", "version": 3},
            {"type": "advisor", "model": ADVISOR_MODEL},
        ],
    },
    betas=["managed-agents-2026-04-01"],
)
```

Replace the shortened IDs with those of your own specialist agents. The advisor is the stronger model that the coordinator consults mid-turn, and you don't create it as a separate agent or define it as a tool. A roster can hold at most one advisor entry. The model must be permitted as an advisor, and an ineligible pairing with the worker model returns a 400 on `agents.create`.